ORTEX is a plugin in the Claude marketplace that puts ORTEX's proprietary stock and financial data inside Claude. The company behind the data, ORTEX, is also the plugin's maker. In the marketplace it is filed under three categories: Finance, APIs and Finances. Its listing opens with the line "Better data. Better decisions." and presents short-interest data as the lead part of what the plugin supplies.